A vendor of access-review dashboards hard-coded a dropdown with five Claude role names, and it worked for every customer so far. Then a university customer reported that the person it calls the primary owner matches nothing in the list.

The dropdown reflects only one of the two organization types that the Admin API supports. Claude Console organizations have five organization-level roles: `user`, `claude_code_user`, `developer`, `billing`, and `admin`. Claude Enterprise organizations can use the Admin API as well, but their set of roles is different, and it includes owners and a primary owner.

A primary owner therefore signals a Claude Enterprise organization. The dashboard should keep the five-role list for Claude Console customers only and handle Claude Enterprise customers separately, without assuming that the Console role names apply to them.